Once a listing has produced a downloadable file `f` from a Claude Managed Agents (beta) session, the next need is its content in memory. In the Anthropic Go SDK, the request uses the file ID, the body of the response is drained into a byte slice, and the body is closed. Files with `Downloadable` false get a 400 instead. Note the namespace change: the listing came from `client.Beta.Files`, but the fetch is `client.Files.Download`.

```go
func fetch(ctx context.Context, fileID string) ([]byte, error) {
    resp, err := client.Files.Download(ctx, fileID, anthropic.FileDownloadParams{})
    if err != nil {
        return nil, err
    }
    defer resp.Body.Close()
    return io.ReadAll(resp.Body)
}
```